Shelf-label copy for a grocery chain came out of a bulk `claude-opus-5-6` job, and the export script reads the first content item of each reply as the label. The developer wants code that still works when that first item isn't text, or when no text is present.

For a Message Batches API result whose type is `"succeeded"`, the Anthropic Python SDK puts the message at `result.result.message`. Its `content` is a list of blocks, each with a `type`, so the script should pick by type instead of by position:

```python
# client is an anthropic.Anthropic() client; message_batch came from create
for result in client.messages.batches.results(message_batch.id):
    if result.result.type == "succeeded":
        msg = result.result.message
        text = next((b.text for b in msg.content if b.type == "text"), "")
        print(f"[{result.custom_id}] {text[:100]}")
```

`next` returns the first text block's `text`. Its second argument supplies an empty string when the message has no text block, which the export can flag for review.